Of the three internal tools that a flower delivery startup offers Claude, `orders` and `drivers` work. The third, `gift_cards`, fails with a secure connection error on every call.

The name is the difference. Each tool is a Model Context Protocol (MCP) server with its own route on an MCP tunnel in Claude Enterprise, and the route name forms the subdomain of the connector URL. A wildcard certificate doesn't cover an underscore, so the tunnel's proxy logs `tls handshake failed` for each request to that route.

The developer works in order. First, she renames the route with a hyphen, as `gift-cards`. Second, she applies the change to the install. Third, she adds the connector in claude.ai with the new URL, because the connector URL changes along with the name. A research preview tunnel needs release 3.0.0 or later for this fix.